At an engineering consultancy, Gareth has one agent running on Claude Managed Agents and now plans a setup with several agents, callbacks to his Ruby server, and a credential that is supplied as an environment variable. His project is pinned to version 1.37.0 of the Anthropic Ruby SDK, and he has to justify the upgrade target to his lead.

Two releases are relevant. Version 1.39.0, released on 2026-05-06, added support for Managed Agents multiagents, outcomes, webhooks and vault validation, which covers the several-agent design and the callbacks. Version 1.48.0, released on 2026-06-09, added support for Managed Agents deployments and environment variable credentials.

Stopping at 1.39.0 would leave out the credential type he wants. Gareth's target is 1.48.0 or later, which includes both sets of features.